**Q: How do I kick off a Claude artifact from a template? Also, I made a deck last week and can't remember which chat it was in.**

There are three ways to begin from a template, which is a starting point for work you'll share, such as Docs, Slides, or Design:

1. Ask Claude for one in any chat.
2. Select "Output" in the message box and choose the template.
3. Open the Artifacts tab and pick one there.

You don't need the original chat to find your deck. Everything you make is saved to Artifacts at claude.ai/artifacts. That page shows all your artifacts together, lets you organize them, and lets you start a new one from a template. Which templates you can choose depends on your plan.